It is Monday, and the agent that recaps a chess club's weekly ladder will not run until Friday evening. The developer does not want to wait four days to learn whether the timing is right.

With scheduled deployments in Claude Managed Agents (beta), which start sessions on a cron schedule, the create response shows it immediately. The response is a deployment object with `id`, `status`, `paused_reason`, and `schedule`:

```json
{
  "id": "depl_01xyz",
  "status": "active",
  "paused_reason": null,
  "schedule": {
    "type": "cron",
    "expression": "0 20 * * 5",
    "timezone": "America/New_York",
    "last_run_at": null,
    "upcoming_runs_at": [
      "2026-05-09T00:00:00Z",
      "2026-05-16T00:00:00Z",
      "2026-05-23T00:00:00Z"
    ]
  }
}
```

`upcoming_runs_at` lists the next fire times, so he reads them to confirm the schedule was set correctly. These timestamps are exact, while actual execution applies jitter of at most 9 minutes.